**The second model keeps the conversation after a refusal retry**

Claude Platform's pattern "Retrying a refused request on another model" does not end at the resend. Once the developer's code has detected a refusal and sent the request to a second model, the conversation is kept with that second model. For instance, in a writing assistant where one message was refused and then retried, the user's follow-up messages go to the second model too, not back to the model that refused.